**How to update an old Claude Code setup across versions 0.2.82 to 1.0.7**

Scripts and configuration written for early 0.2 releases of Claude Code, Anthropic's terminal coding tool, can rely on names and formats that later changed. Work through these checks in version order.

1. **Update tool names (0.2.82).** Tools were renamed for consistency, for example LSTool to LS and View to Read. This release also added support for `--disallowedTools`.
2. **Stop depending on the MCP wizard (0.2.108).** The wizard interface for MCP (Model Context Protocol) servers was deprecated in favor of other MCP commands. The release also introduced `BASH_DEFAULT_TIMEOUT_MS` and `BASH_MAX_TIMEOUT_MS`.
3. **Fix JSON parsers (0.2.117, breaking).** JSON output from `--print` now returns nested message objects. The stated reason was forward compatibility as new metadata fields are introduced. New in the same version were `settings.cleanupPeriodDays`, the `CLAUDE_CODE_API_KEY_HELPER_TTL_MS` environment variable and `--debug` mode.
4. **Unescape Bedrock ARNs (0.2.125, breaking).** An ARN (Amazon Resource Name) passed to `ANTHROPIC_MODEL` or `ANTHROPIC_SMALL_FAST_MODEL` should no longer contain an escaped slash. Write `/` instead of `%2F`.
5. **Replace the debug variable (0.2.125).** `DEBUG=true` was removed. To log all requests, use:

```bash
ANTHROPIC_LOG=debug
```

6. **Move to `settings.json` (1.0.7).** The `allowedTools` and `ignorePatterns` entries migrated from `.claude.json` to `settings.json`, and the `claude config` commands were deprecated in favor of editing `settings.json`. Type `/permissions` where you used to type `/allowed-tools`, since the command was renamed.

Steps 3 and 4 are the two that the changelog labels as breaking changes.